**Q: `not_found_error` on a Claude API call, and the endpoint URL is definitely right. What else can be "not found"?**

The model can. A typo in the `model` field of a Claude API request returns a 404 `not_found_error`, so compare the ID you send character by character against a valid one. For example, `claude-opus-5-6` is a valid model ID:

```json
{
  "model": "claude-opus-5-6",
  "max_tokens": 1024,
  "messages": [{"role": "user", "content": "Summarize this paragraph."}]
}
```

If the spelling checks out, a 404 can also mean that the model is not available to your organization. A 404 is not retryable, so resending the same request gives the same result until you change it.